A missing plant quote template does not stop a make-to-order quote from being assembled. The substitute is a neutral quote structure with every required section still covered, together with a flag saying that the controlled template was unavailable. Ordinarily the plant's own template, captured during `onboarding`, would be used because a quote is a controlled document. Both the rule and its fallback come from quote-build, a skill in Anthropic's Claude for Manufacturing plugin.